# Code review: Admin API values for an Azure managed identity federation with Claude

This change defines a Workload Identity Federation issuer and rule so that an Azure managed identity using v2.0 Microsoft Entra ID tokens can call the Claude API. The author chose the Admin API over the Claude Console wizard (**Connect workload**, then the **Microsoft Entra** tile, at `platform.claude.com/keys/workload-identity`). That choice is fine: the wizard would create the issuer, service account and rule, and both routes take the same values.

Issuer, which registers the Entra tenant:

```json
{
  "name": "azure-prod-tenant",
  "issuer_url": "https://login.microsoftonline.com/<TENANT_ID>/v2.0",
  "jwks": { "type": "discovery" },
  "max_jwt_lifetime_seconds": 86400
}
```

Rule, which matches token claims and targets a service account:

```json
{
  "name": "azure-inference-worker",
  "issuer_id": "fdis_...",
  "match": {
    "audience": "api://<APP_ID>",
    "claims": {
      "oid": "<object ID>",
      "tid": "<TENANT_ID>"
    }
  },
  "target": {
    "type": "service_account",
    "service_account_id": "svac_..."
  },
  "workspace_id": "wrkspc_...",
  "oauth_scope": "workspace:developer",
  "token_lifetime_seconds": 600
}
```

**Blocking: `audience`.** The `api://<APP_ID>` form is the resource value a workload sends when requesting its Entra token. For v2.0 tokens the rule needs the audience app registration's client ID, so this line should read `"audience": "<APP_ID>"`, the bare GUID. Please decode a token and paste its exact `aud`.

**Approved: `claims`.** The managed identity's object ID in `oid` and the tenant ID in `tid` are the right pair to match.

**Approved: `jwks`.** Discovery mode fits because Entra serves an OpenID Connect discovery document at the tenant-specific issuer URL. That URL contains the tenant ID, so federating another tenant will require a separate issuer record.

**Question answered: `600` versus `86400`.** The author asked whether these numbers conflict. They do not. `token_lifetime_seconds` is the lifetime of the Anthropic access token returned by the exchange, which the SDK refreshes, while `max_jwt_lifetime_seconds` on the issuer concerns the Entra token being presented.